**Can I pass `service_tier="priority"` to force priority handling?**

That isn't one of the accepted values. The `service_tier` parameter on the Claude Messages API takes two: `"auto"` and `"standard_only"`. The string `"priority"` appears in the response, under `usage.service_tier`, when a request was assigned Priority Tier. To get priority handling, use `"auto"` or simply omit the parameter, since `"auto"` is the default. In that mode the request uses Priority Tier capacity if it's available and falls back to your organization's other capacity if it isn't. Choose `"standard_only"` when a request should use only standard capacity. Priority Tier itself requires an existing capacity commitment; these are no longer sold, and service tiers are legacy.